Developers' `/model` pickers in Claude Code can be filled from the organization's LLM gateway, provided the gateway serves `/v1/models`. Claude Code calls that endpoint as it starts and filters the result: the model IDs that get added are those containing `claude` or `anthropic`. An administrator who wants this behavior distributes the environment variable `CLAUDE_CODE_ENABLE_GATEWAY_MODEL_DISCOVERY`.